**I have big tool definitions cached on the Claude API. Which tweaks keep those but cost me everything after them?**

Four changes behave that way: editing the system prompt content, changing `speed`, toggling web search, and toggling citations. The prompt cache has three tiers (tools, system, messages), and these changes land on the system tier. Your tools cache stays valid, while the system cache and the messages cache are both invalidated. In a long conversation that means the accumulated history no longer reads from cache, even though the messages themselves haven't changed. The web search toggle surprises people in both directions: it doesn't count as a tool-definition change that rebuilds all three tiers, yet it costs more than the messages cache alone.